What happens when an OpenAI SDK client sends `{"type": "enabled", "budget_tokens": 2000}` as `thinking` to a Claude model whose native API rejects `enabled`? Anthropic's OpenAI SDK compatibility layer converts the setting, and the budget, while mandatory, does nothing on that model. Naming the target mode outright fails, because `{"type": "adaptive"}` draws a 400 error, and OpenAI's `reasoning_effort` field is ignored. The mode that the conversion produces is adaptive thinking.